Lena, a frontend developer using the Claude Code extension for VS Code, gets a proposed edit with five changes. She likes three and wants to decline two.

Claude Code 2.1.275 (September 17, 2026) added accept and reject buttons under each change in the extension's proposed-change diff tab, so she can review the edit change by change.

The release brought three more additions to VS Code that fit her day. When a saved memory is out of date, she can view, edit or delete it inside the Memory dialog. When a screenshot of a layout bug speaks for itself, she can send the attached image without typing any text. And when the server list in the MCP servers dialog fails to load, a Retry link lets her try again.